**The rollout of my self-hosted Claude Managed Agents servers failed after a config change, but the old pods are still serving. Can it wait until Monday?**

Fix it now. If the new servers can't start, the old ones keep the old settings only until they restart, so the working state you see isn't one to rely on.

The sequence on Kubernetes, once `helm upgrade` has applied a settings change, is a restart followed by a status check:

```bash
kubectl -n cma-server rollout restart deployment -l anthropic.com/role=server
kubectl -n cma-server rollout status deployment -l anthropic.com/role=server --timeout=5m
```

The first command restarts the servers, and the second reports the result with a five-minute timeout. Treat a failure from the second command as something to correct right away.